**Is Claude's code sandbox limited to Python?**

*Last time I tried the code execution tool on the Claude API, it could only run Python. I need shell commands and file editing now, so I assume I have to build that myself?*

That limit belonged to the legacy version, `code_execution_20250522`, which is Python-only. The current versions, `code_execution_20250825` or later, support Bash commands and file operations. With them Claude can run system commands and create and edit files, including writing code, inside Anthropic's sandboxed container.

If your requests still name `code_execution_20250522` as the tool type, change it to `code_execution_20250825` or a later version to get Bash and file support. Python execution continues to work after the change.